`cancel-ralph.md`, the command file that cancels an active loop in the Ralph Loop plugin for Claude Code, lists three entries under `allowed-tools` in its frontmatter, the settings block at the top of the file. Each is narrowly scoped to `.claude/ralph-loop.local.md`: a Bash test, a Bash removal and a read. The frontmatter also sets `hide-from-slash-command-tool` to `"true"`.

```yaml
allowed-tools: ["Bash(test -f .claude/ralph-loop.local.md:*)", "Bash(rm .claude/ralph-loop.local.md)", "Read(.claude/ralph-loop.local.md)"]
hide-from-slash-command-tool: "true"
```